Dmitri maintains a busy open-source library and spends most of his day in a terminal window. His project uses Mergify, and he wants a way to manage it from that same window while he works with Claude. He wonders whether a ready-made add-on exists for this and who publishes it.

The Claude marketplace lists a plugin named Mergify, and its maker is Mergify itself. The plugin provides skills for the Mergify CLI, the command-line interface to Mergify, so that Mergify can be managed directly from the terminal. That matches Dmitri's goal of staying on the command line. He can find it at https://claude.com/marketplace/plugins/mergify, where the listing opens with the summary "Mergify CLI: manage merge queues, stacked PRs, Test Insights, merge protections, and config from the terminal."